Henji ("reply") is one of the Nakama, the agents that Anthropic business development representative Shahboz Ibragimov runs on Claude Managed Agents. He wrote in October 2026 that it scans his inbox hourly for customer emails that need a response and prepares a draft reply from the fleet's shared knowledge base. The draft is in Japanese or English, depending on the thread, and Ibragimov can then review, edit and send it.